**Supplying an SDK Key and a JWT token to the Zoom Cobrowse SDK**

An SDK Key and a JWT token both reach the Zoom Cobrowse SDK through the config object used at initialization:

```javascript
const cobrowse = new ZoomCobrowse(config);
```

Each value has its own option, and the type of each is string. According to the API reference in the Zoom plugin's `cobrowse-sdk` skill (in Anthropic's `knowledge-work-plugins` repository), the key belongs in the option named `sdkKey`, while the JWT token belongs in the option named `token`.